ZDR, short for Zero Data Retention, is unavailable for Claude Managed Agents (beta) apart from a single exception. Self-hosted Managed Agents under Legacy ZDR is the one case that qualifies. Managed Agents sessions are stateful resources, and a session's transcript persists until you delete it, so removal depends on your action.